**`BrowserClickTarget`**

`BrowserClickTarget` is a type in the browser toolset of the Claude Messages API that says where to act. It takes one of two forms. A `BrowserCoordinateTarget` names a viewport coordinate, while a `BrowserRefTarget` names an element reference. The `type` field tells the forms apart, with `"coordinate"` for the first and `"ref"` for the second.

```json
{ "type": "coordinate", "x": 120, "y": 340 }
```

```json
{ "type": "ref", "ref": "ref_7" }
```